**Quick reference: Claude Tag commands, matched to symptoms**

Claude Tag, Claude working in a team's Slack, understands a short list of commands. Each is sent as @Claude followed by the exact command word.

| Symptom | Send | Result |
|---|---|---|
| You can't tell whether it is still working | `@Claude !status` | An answer that only you can see |
| The session is stuck or has the wrong context | `@Claude !restart` | Resets the session |
| One thread is too noisy | `@Claude !mute` | Quiets that thread only, by design |
| A muted thread needs Claude again | `@Claude !unmute` | Undoes the mute |
| You need the channel's settings | `@Claude !configure` | Returns the link to the Configure page |

The list also includes `!fork`, `!help`, `!feedback` and `!scheduled`.

Some situations need no command word. A noisy thread can be quieted just by saying so in that thread. Removing Claude Tag from a channel entirely uses `/remove @Claude`.

A busy channel that has gone quiet also needs only a mention. After a lot of messages pile up since its last post in a channel, Claude Tag stops reading that channel without announcing it, and its unprompted replies end. A mention starts it reading again.

The Configure page has a second entrance besides `!configure`. Each Claude reply closes with a footer, and outside Grid-shared channels the Configure link in it opens the channel's page. Anyone in the channel who is also in the Claude organization can adjust Claude Tag's behavior there, through the `How Claude participates` choice and `Channel instructions`.